**Archive Tunnel (Claude API)**

Archive Tunnel is the Claude API endpoint that archives an MCP tunnel. Its method is POST, and the tunnel's ID goes in the path:

```
POST /v1/tunnels/{tunnel_id}/archive
```

Archival is irreversible, so a tunnel archived by this call cannot be restored afterwards. The endpoint belongs to the Tunnels API, which is in research preview, requires the `anthropic-beta: mcp-tunnels-2026-06-22` header and may change without a deprecation period.